Someone who wants Claude to onboard a business and its workers, then run a payroll and approve it, has a marketplace option built for that work. The same option generates audit and census reports, configures benefits and deductions, and creates embeddable component links. It is the Check server, listed in the Claude marketplace for the US payroll infrastructure platform Check.